The `jwt-claim-enforcer` executor, part of a Keycloak client profile, limits the claim `platform` to `managed_agents` in a realm that accepts workload authorization grants from a self-hosted Claude Managed Agents deployment. To test it, replace the executor's claim name with one that grants lack, such as `platform_test`. Then have the test agent, whose user holds every scope's role, call a tool. The session's deployment log must have an `answer` of `invalid_request`.